**Decision Guide: Matching an Etsy Seller's Question to a Skill**

The Claude marketplace plugin Sale & Profit Check for Etsy divides its work among skills, each intended for a particular kind of question. This guide covers four of them and starts from what the seller is asking.

**"Which of my listings make money?"** The skill for this is profit-by-listing. It reports each Etsy listing's profit and margin (profit as a share of price) at the current price, with Etsy fees and cost deducted, and puts the lowest first. A request for a margin report belongs here too.

**"Should I raise my prices?"** Turn to price-change-check. It works in both directions, checking what a higher or a lower Etsy price does to profit per sale, and it shows how many fewer sales would still earn the same. It also suits a seller who asks what a price increase brings.

**"How much can I discount?"** This is the job of find-discount-limit. The seller chooses a profit or margin to keep, and the skill finds the biggest discount the listing can take while keeping it. Questions about the lowest acceptable price go to this skill, as do questions about break-even for a sale, the point where it neither earns nor loses money.

**"When should I run a sale?"** Timing questions go to choose-sale-dates. It shows the next good moments for an Etsy sale, with Black Friday and Mother's Day as examples, and checks the profit for a planned discount percentage. A seller who wants a sale plan is served by the same skill.